**Checking that an MCP server's resources work**

After defining resources (data exposed to clients at URIs) in a Python Model Context Protocol (MCP) server, a developer will want to read them and see what comes back. For a server file named `mcp_server.py`, start it from the terminal like this:

```bash
uv run mcp dev mcp_server.py
```

With the server running, the remaining step happens in a web browser: connecting to the testing interface known as the MCP Inspector.